**I work at a PE fund and get a steady stream of teasers. Does Anthropic's financial-services repo have anything for a first look at them?**

Yes. The private-equity vertical plugin in Anthropic's GitHub repository anthropics/financial-services includes a slash command called `screen-deal`, which screens an inbound deal supplied as a CIM or a teaser. Vertical plugins in that repository bundle skills, slash commands and data connectors by financial-services vertical. The command is defined in `plugins/vertical-plugins/private-equity/commands/screen-deal.md`, where its description reads:

```
description: Screen an inbound deal (CIM or teaser)
```

The repository's README cautions that nothing in it is investment, legal, tax or accounting advice and that you are responsible for verifying outputs.